Going through access logs, a platform administrator called Ruth finds `DELETE` requests hitting the team's MCP endpoint whenever a colleague finishes testing with the MCP Inspector. She wonders whether something is being removed.

What she sees is session teardown. The endpoint is reached over Streamable HTTP on a legacy connection, which means the protocol from before the 2026-07-28 revision. Such a connection may carry a session id that the server assigns and that travels in the `Mcp-Session-Id` header. The client ends that session with an HTTP `DELETE`. The id is optional, so not every legacy connection has one.

The pattern does not appear on modern (2026-07-28) connections. Those are sessionless and per-request, so the client SDK has no session id to tear down and sends the server no `DELETE`.